**Match the rejected action to its cause**

Note exactly what Anthropic refused while you configured a workspace for Enterprise Frontier Safeguards (EFS). If it was a bucket or key, Anthropic Human Review is still on, so attach the bucket and turn Human Review off together in a single Admin API request that sets both storage fields. If it was enabling EFS or disabling Human Review, look at two causes. The Compliance API may be off and needs to be turned on, or the target may be the Default Workspace, in which case you use a different workspace.